**Get a Dream with curl**

Get a Dream retrieves a dream, an asynchronous job that reorganizes a memory store, from the Claude API by ID. With curl, the request goes to `api.anthropic.com` and carries the version header, the beta header and the API key as a bearer token. `$DREAM_ID` holds the `drm_...` ID. The Dreams API is in research preview.

```bash
curl https://api.anthropic.com/v1/dreams/$DREAM_ID \
    -H 'anthropic-version: 2026-10-21' \
    -H 'anthropic-beta: dreaming-2026-04-21' \
    -H "Authorization: Bearer $ANTHROPIC_API_KEY"
```